**There's no `BetaMessageCreateParams` that I can find for compaction in Rust. Can I reuse the `MessageCreateParams` from `types::messages`?**

No. Compaction is a beta feature of the Claude API, and in the Rust SDK (itself in beta) the request is built from the types in `anthropic::types::beta::messages`. Most of them carry a `Beta` prefix, such as `BetaMessageParam`, but `MessageCreateParams` keeps its plain name. Import it from the beta module rather than `types::messages`, and send it through `client.beta().messages()`:

```rust
use anthropic::types::beta::messages::{
    BetaCompact20260112Edit, BetaContextManagementConfig, BetaMessageParam, MessageCreateParams,
};

let params = MessageCreateParams::new("claude-opus-5-6", [BetaMessageParam::user("Hello")], 16000)
    .add_beta("compact-2026-01-12")
    .context_management(BetaContextManagementConfig::new().add_edit(BetaCompact20260112Edit::new()));
let message = client.beta().messages().create(&params).await?;
```

The three arguments to `new` are the model, the messages and `max_tokens`.